**We publish our own plugins, and I'd like to join the usage analytics to what the Plugins API gives us. Which field is the join key?**

Use `organization_plugin_id`. On a row from the Claude API's Get Plugin Usage endpoint (`/v1/organizations/analytics/plugins`), it holds the ID of your organization's own plugin that matches the row, and the Plugins API uses that same ID. The field is null when no plugin of yours matches or when the ID is unknown.

One caution applies to the numbers: usage reported for this ID may include other plugins that have the same name, so the row may not be exclusively your plugin's activity. A future API version will move this ID to `plugin_id`.